On his third day, a new employee hears the same abbreviation in every meeting and feels awkward asking what it means. He also needs a letter confirming that he works at the company and has no idea whom to contact.

At Anthropic, new hires take such questions to Ask Claude, an internal knowledge assistant that Anthropic developed. Ask Claude connects to all company documentation sources through MCP (Model Context Protocol) integrations. Anthropic says new hires use it during onboarding for questions they might hesitate to put to colleagues. Its two examples match this employee's situation: "What does this acronym stand for?" and "How do I get an employee verification letter?"